Arjun built a market-research agent on the Claude API that searches the web and runs code. His home-made estimate is based on token counts alone, and he suspects that it understates what the agent really costs.

The Cost page in the Claude Console (platform.claude.com/cost) covers the missing part. Its total cost statistics give an overview of total spending for the selected period, and that total includes web search costs and code execution costs. Arjun chooses the Workspace where the agent runs and the month he cares about, then reads the total there in place of his token-only estimate. The page shows token cost and tool use costs, both of which update with his selections. It is visible to users with the Developer, Billing, or Admin role.